Grace maintains an announcement bot for a community theatre's remote rehearsals. She has written the class that produces the bot's voice and now wonders where, and when, to attach it.

In the Zoom Video SDK for Linux, a virtual audio mic is a class implementing `IZoomVideoSDKVirtualAudioMic` that sends custom audio into a session. The Zoom plugin's Linux guide in anthropics/knowledge-work-plugins says to set it before joining, on the `ZoomVideoSDKSessionContext` object that is passed to `joinSession`. With a mic class named `MyAudioMic`, the setup looks like this:

```cpp
// Set before joining
session_context.virtualAudioMic = new MyAudioMic();
session_context.audioOption.connect = true;
session_context.audioOption.mute = false;

IZoomVideoSDKSession* session = video_sdk_obj->joinSession(session_context);
```

Grace assigns her object to `virtualAudioMic`, sets `audioOption.connect` to `true` and sets `audioOption.mute` to `false`. All three assignments come ahead of the join call.